**Q: What does "4D" stand for in the AI Fluency courses on Claude Academy?**

The name refers to the four parts of the 4D AI Fluency framework, each beginning with the letter D:

1. Delegation
2. Description
3. Discernment
4. Diligence

Two of the "Start here" courses in Claude Academy's Claude for higher education collection apply this framework. AI Fluency for students applies the four parts to student life. AI Fluency for educators helps faculty, instructional designers, and education leaders apply them to course design, learning materials, and teaching practice.